**Q: Need Claude Approvals off company-wide. Where's the switch, and is it reversible?**

Go to **Organization settings > Claude Ship** (claude.ai/admin-settings/claude-ship) and click **Block globally** in the **Approve** row. That turns off Claude Approvals, the GitHub check that reports who still has to approve a pull request, for the whole Claude organization. It takes an Owner role or the Claude Ship Admin permission.

It is reversible: click **Allow policy files** in the same row to turn Approvals back on.

Before you click **Block globally**, turn on GitHub's **Dismiss stale pull request approvals when new commits are pushed** setting where approvals are required, and remove **Claude Approvals** from your required checks. Once Approvals is off, dismiss Claude's approving reviews on open pull requests.